**Showing where an answer came from in a supplied document**

An application that sends documents to Claude often needs more than a correct answer. Its users want to see which passage each statement rests on. The Claude API covers this need by letting Claude point to particular parts of the supplied source material, so every piece of information can be matched with its place of origin. The name of this feature is citations, and it works on documents that you include in the request.